# Reference card: model IDs that support structured outputs

Twenty model IDs support structured outputs, the Claude Platform feature that keeps a response within a JSON schema supplied by the developer. The table arranges them by family, so a developer can look up the string that goes in a request's `model` field.

| Family | Claude 4 generation | Claude 5 generation |
|---|---|---|
| Opus | `claude-opus-4-5-20251101`, `claude-opus-4-6`, `claude-opus-4-7`, `claude-opus-4-8` | `claude-opus-5`, `claude-opus-5-5`, `claude-opus-5-6` |
| Sonnet | `claude-sonnet-4-6` | `claude-sonnet-5`, `claude-sonnet-5-5`, `claude-sonnet-5-6` |
| Haiku | `claude-haiku-4-5-20251001` | `claude-haiku-5-5` |

Two more families complete the roster:

- **Claude Mythos** has four supported IDs: `claude-mythos-preview`, `claude-mythos-5`, `claude-mythos-5-1` and `claude-mythos-5-2`.
- **Claude Fable** has three: `claude-fable-5`, `claude-fable-5-1` and `claude-fable-5-2`.

A few patterns help with recall. Opus has the longest list, with seven IDs split four and three across the two generations. Sonnet and Haiku each contribute exactly one Claude 4-generation entry. Only two supported IDs end in a date, `claude-opus-4-5-20251101` and `claude-haiku-4-5-20251001`. Mythos and Fable share the suffixes `-5`, `-5-1` and `-5-2`, and Mythos adds a preview ID that Fable lacks.

Platform status is recorded separately from model support. Structured outputs are stable on the Claude API and on Microsoft Foundry. They are also stable on Claude Models on Google Cloud, which comes in an Anthropic managed variant and a Google managed variant, both with the same status. Amazon Bedrock, Amazon Bedrock (bedrock-runtime) and Claude Platform on AWS carry stable status too.